**Capabilities of the Slack MCP server**

The Slack MCP server, which the Slack plugin for Claude Code and Cursor IDE connects to, provides four groups of capabilities:

- **Search** finds messages, files, users and channels, both public and private.
- **Messaging** sends messages, retrieves channel histories and accesses threaded conversations.
- **Canvas** creates and shares formatted documents and exports content as markdown.
- **User Management** retrieves user profiles, including custom fields and status information.